**Q: My Claude Opus 5.6 agent spent more tokens than its `task_budget` allowed, and no error came back. Bug?**

That's expected. In the Messages API, a task budget (beta, header `task-budgets-2026-03-13`) goes in `output_config.task_budget`, and it is advisory. The API does not stop Claude when the budget is reached. Claude Opus 5.6 receives a countdown of remaining tokens and paces its work against it, but it might occasionally run over when interrupting an action would be more disruptive than completing it.

The enforced limit is `max_tokens`, which caps each individual request and truncates the response with `stop_reason: "max_tokens"`. Set both arguments in your Python request:

```python
max_tokens=128000,  # enforced, per request
output_config={
    "task_budget": {"type": "tokens", "total": 64000},  # advisory, whole loop
},
```